**Core settings for the local Microsoft 365 connector**

*First time configuring this! What values do I need for the on-device Microsoft 365 connector in Claude Desktop on third-party inference, and how do I limit what Claude can do?*

The on-device option is the local connector, and you set it up with two identifiers from your organization: `tenantId` and `clientId`. It relies on one dedicated public client app that you register in your Microsoft Entra tenant. Two more settings, `scope` and `toolPolicy`, let administrators choose what Claude can read and what it can write. Write actions, such as sending mail or managing calendar events, also depend on the write scopes approved in Microsoft Entra.